Zero Data Retention for Claude Code is obtained differently depending on how you authenticate. On a Claude subscription it is available to qualified Enterprise accounts. On the Anthropic Console and Claude Platform on AWS it is available to qualified accounts. On Google Cloud (Anthropic managed) it is available on request through your Anthropic account representative. On Amazon Bedrock, Google Cloud (Google managed), and Microsoft Foundry it is subject to your agreement with AWS, Google Cloud, or Azure respectively.